Quota in the Compliance API, the per-minute request budget, is charged for some rejected requests and not for others. Authentication failures are free because they are rejected before the rate limiter. These cover a missing key, an unrecognized key, and a Claude API key sent where a Compliance Access Key or Admin API key is required. A valid key that lacks the endpoint's required scope gets further: it consumes one quota unit and then receives a 403. Security posture is the exception, since it checks scope first and its missing-scope 403 uses no quota.